Estimating the cost of a Claude task with many tool calls, or choosing its output limits, means accounting for reasoning that can occur between those calls. The same reasoning matters when an agent's next move hinges on a tool's output, and it explains thinking that turns up midway through a tool loop. On Claude Platform, all three situations trace back to one feature, interleaved thinking.